A public library's reference bot on Claude Mythos 5.1 rebuilds the description of its `search_catalog` tool whenever a branch adds a new collection, even in the middle of a patron's chat.

Preserved thinking on this model ties each `thinking` block to the tools in force when it was produced, so rebuilding a same-name tool's description or schema breaks it. The cause is Tier 2 (Fixable).

An append-only form, one that leaves sent content unchanged, exists only under the `inline-tools-2026-09-15` beta. There, a `tool_addition` carries the new definition.

Without that beta, two options remain:

1. Keep sending the first-sent bytes of `search_catalog` for the life of the conversation and accept the stale definition.
2. Offer the changed text under a new tool name, such as `search_catalog_v2`. Adding a tool has its own append-only form, `tool_addition`, with the entry left in `tools`.